Arithmetic validation in the S&P Global tear-sheet skill (GitHub repository anthropics/financial-services) is enforced in Step 3b, Calculate Derived Metrics. That step is a dedicated calculation pass which takes place before document generation begins. Five kinds of figures are checked there: margin calculations, growth rates, segment totals, percentage columns and valuation cross-checks. The full validation checklist is kept with Step 3b, and the skill's Arithmetic Validation heading points to it.